Months ago, an administrator pushed a device profile with a single plugin-related key, `organizationPluginsUrl`, and forgot about it. Separately, someone had entered retention periods in the Admin Console that had never taken effect on those devices.

She should check both now. In third-party (3P) deployments, Claude Desktop v4.16336.0 (2026-11-03) changed a setting left past its deprecation date, `organizationPluginsUrl` being one example, to be ignored rather than treated as an error. A device profile holding only such settings no longer locks local settings, and it no longer sets aside the Admin Console's configuration.

The consequence is that the Admin Console's retention periods then apply and delete idle sessions for good. Before such devices update, she should look for profiles made up only of expired settings and confirm that the Admin Console's retention periods are the ones she wants.